**Q: What are the actual calls to get a remote screen share drawn into my window with the Zoom Video SDK on Windows, and how do I know it worked?**

Use the Canvas API, which has the SDK render the share to your window handle. Start from `pShareAction`, the `IZoomVideoSDKShareAction*` passed to `onUserShareStatusChanged`, and take the canvas from it, not from the user. Check that the canvas isn't null, then subscribe with your HWND, called `shareWindow_` here:

```cpp
IZoomVideoSDKCanvas* shareCanvas = pShareAction->getShareCanvas();
if (!shareCanvas) {
    return;
}

ZoomVideoSDKErrors ret = shareCanvas->subscribeWithView(
    shareWindow_,
    ZoomVideoSDKVideoAspect_Original
);
```

If `ret` equals `ZoomVideoSDKErrors_Success`, the subscription succeeded. These steps follow the Windows Video SDK guide in the Zoom plugin, a partner-built Claude plugin in Anthropic's knowledge-work-plugins repository.